Logging out of Claude on the device in hand can be done from the main menu or, with the same result, from the page that lists the account's logins. For the second route, open Settings > Account, look for the entry marked Current, open its three-dot menu (⋮), pick "Log out," and confirm. That list is the Active sessions section.